The pia-generation component is part of Privacy Legal, a plugin listed on the Claude marketplace. It generates a Privacy Impact Assessment (PIA) in house format for a new feature, product or processing activity. The structure it follows is the one learned from the user's seed PIA. According to the listing, it is used when someone makes a request such as "write a PIA".